**Q: Swift, Zoom Meeting SDK on iOS. How do I check AI Companion status and features?**

Import `MobileRTC`, get the meeting service from `MobileRTC.shared().getMeetingService()`, and call `getInMeetingAICompanionController()` on it. That is the pattern in the AI Companion reference of the partner-built Zoom plugin for Claude, in Anthropic's knowledge-work-plugins repository. With the controller, `isAICompanionEnabled()` reports whether AI Companion is enabled, `getAvailableFeatures()` gives the feature list once cast to `[MobileRTCAICompanionFeature]`, and `isFeatureAvailable(.smartSummary)` checks Smart Summary, the auto-generated meeting summary.

```swift
import MobileRTC

guard let meetingService = MobileRTC.shared().getMeetingService(),
      let aiController = meetingService.getInMeetingAICompanionController() else {
    return
}

let isEnabled = aiController.isAICompanionEnabled()

if let features = aiController.getAvailableFeatures() as? [MobileRTCAICompanionFeature] {
    for feature in features {
        print("Feature: \(feature.rawValue)")
    }
}

let hasSummary = aiController.isFeatureAvailable(.smartSummary)
```